Who fills in a post's text and images depends on the Canva plan. With Pro or Teams, the owner does it inside Canva: Claude makes copies through `POST /v1/designs` and spells out the text and image edits to apply. With Enterprise, autofill does it: each candidate design gets its own `POST /v1/autofills` call containing the template ID and field values. Both routes are the candidate generation step defined by canva-creator, which is one of the skills in Anthropic's small-business plugin.